Checking tool input is the handler's job for a Go tool that has `EagerInputStreaming` set and runs under a runner in the Anthropic Go SDK for the Claude API. A tool declares a schema through `InputSchema()`, yet the input is not compared with that schema by the runner. The component that skips this validation is the beta streaming tool runner from `client.Beta.Messages.NewToolRunnerStreaming`, so the check belongs in the tool's own handler code.